The Oneteam connector, which gives Claude access to Oneteam's Employee Experience Platform, covers the feed and messaging. Through it, Claude can publish organisation messages or schedule them, addressed either to everyone or to a targeted audience. Claude can read the social feed and search it, and it can pull the comments and replies on any post to analyze how people responded. The connector's tools include `create_organisation_message`, `get_feed_messages` and `get_message_comments`.